Which model is in use, is thinking enabled, and what shape does each turn have? Those checks belong ahead of any payload comparison when a Claude API loop keeps writing its whole conversation to the prompt cache. If thinking is on and the model strips thinking blocks from prior turns, the cache is invalidated on the server. A payload diff shows nothing for this server-side invalidation, and cache diagnostics cannot localize it either.